Having searched every Agent Platform menu, a developer on a recipe-planning app still cannot find where to name the storage location and encryption key for copies of Claude conversations. The app calls Claude through Google Cloud's Agent Platform and has been given access to Enterprise Frontier Safeguards (EFS), the beta feature that keeps encrypted copies of covered prompts and responses in the customer's own Cloud Storage buckets.

The search came up empty because the setting lives elsewhere. Buckets, and Cloud KMS keys if the team wants them, are set with the data controls API, a beta API that is called on the Claude API and not on Agent Platform. Keys are optional. Setting a bucket does not start storage on its own: EFS leaves the bucket unused until the project is opted in, as described in the setup guide from the Anthropic account team.